After a backend job switches from an API key to short-lived Workload Identity Federation tokens, its traffic no longer has a key ID in the beta Usage and Cost Analytics API on Claude Platform. Find it by grouping on `actor`, where it is credited to the service account the token acts as. Its rows show `api_key_id: null`, the same value given to Claude Console requests and to Claude Code usage following a keyless sign-in.